`SetTracerProvider`, called by itself, does not get Claude API spans into a Go application's OpenTelemetry trace. It registers the tracer provider, the object that creates spans, but it does not cause the Anthropic Go SDK to send the `traceparent` header. That header depends on a second call, which registers a propagator to place trace context in request headers.

```go
otel.SetTracerProvider(provider)
otel.SetTextMapPropagator(propagation.TraceContext{}) // also required
```